**The tool runner and SDK middleware**

The tool runner is an SDK helper on Claude Platform that runs the tool-use loop for the developer. When Claude calls one of the developer's tools, the tool runner runs it and sends the result back. SDK middleware is a hook in the Anthropic SDKs that runs the developer's code at two points: before each request is sent and after its response is received. The tool runner deals with tool calls, while middleware surrounds each request.